A farm-management app lets growers ask questions about a season's harvest spreadsheet. The developer pastes the data into every request and runs his own server to do the calculations.

Two Claude API features, both launched in beta on May 22, 2025, match those chores. The Files API lets him upload a file and then reference it in the Messages API and in the code execution tool. The code execution tool lets Claude run code in a secure, sandboxed environment.

The tool's version matters. The original ran only Python. Version 2, launched in beta on September 2, 2025, replaced it with Bash command execution and direct file manipulation, including writing code in other languages. The app can upload the spreadsheet through the Files API and reference it in the code execution tool for analysis.